The `"disabled"` thinking type does not work on Claude Sonnet 5.5: a request that sends it gets a 400 error. The model runs with adaptive thinking by default, a mode in which it decides how much to think, steered by effort. The lowest available setting turns off up-front thinking:

```
thinking: {type: "between_tools"}
```

This setting has one condition. It must be sent at `high` effort or below.